**An annotated report skeleton for a Claude API latency search**

Before a measured search compares any latency changes on an eval, its report file already holds the plan and five decision rules. The skeleton below shows one way to lay out that opening part.

```text
PLAN
...

DECISION RULES
1. Wait and percentile:
   Limit on a second wait (if any):
   "Meets the target" means:
2. Quality bar, number and test:
3. Cost limit per task:
4. Difference in seconds, test:
   Quick first pass, task subset:
   Quick first pass, drop margin under the bar:
5. Tie-break:

TOTAL CONCURRENCY:

RULE CHANGES (each with its reason)

STAGE RESULTS
```

**Line 1** names which wait is being shortened and at which percentile. If the user also watches a second wait and has a limit on it, that limit goes here and faces the same test as the quality bar. When a latency target exists, spell out what meeting it means. One workable definition is that the point estimate falls under the target in every pass, a pass being one interleaved run of configurations and the baseline over the same tasks.

**Line 4** commits to the test that decides whether two configurations (combinations of model, effort and thinking) differ in seconds. The quick first pass needs two more entries: the tasks it uses, and how far under the quality bar a configuration must fall to be dropped, such as the quality noise plus a few points.

**Total concurrency** is one value for the entire search. Where concurrency or items per request is the lever, time the whole job at production's concurrency instead.

**Stage results** are filled in one stage at a time, each written before the next is read, so no rule gets chosen with its outcome already known.